The person who runs Box for a regional university gets a ticket from the desktop team: they are connecting Claude Desktop, deployed on third-party inference, to Box, and they need "an ID and a secret" from him. He wonders what to create and which return address to enter.

This is the first setup step of the Box connector, and it happens in the Box Admin Console. He creates integration credentials for the Box MCP server, following Box's remote MCP server guide at https://developer.box.com/guides/box-mcp/remote. The redirect URI must be:

```
http://127.0.0.1:53280/callback
```

Box then generates a client ID and a client secret, and he copies both. The client ID goes into the Box server entry for Claude Desktop. In an Enterprise Admin Console setup, a helper script on each device supplies the secret.